**One embedding model, two kinds of text**

Stored product descriptions and incoming questions both become vectors through Voyage AI's voyage-2 model in the Claude Cookbook's Pinecone retrieval-augmented generation recipe (Python, February 18, 2024), but each call labels its text differently. Descriptions headed for the Pinecone index are marked as documents. The question used for searching is wrapped in a one-item list and marked as a query. The label is set through the `input_type` parameter of `vo.embed`, where `vo` is the Voyage client.

```python
question_embed = vo.embed([USER_QUESTION], model="voyage-2", input_type="query")
res = vo.embed(descriptions_batch, model="voyage-2", input_type="document")
```